`SessionStartHookInput` is passed to `SessionStart` hook callbacks in the TypeScript Agent SDK. Its required `source` field is one of five values: `"startup"`, `"resume"`, `"clear"`, `"compact"` or `"fork"`. Seven further fields are optional: `agent_type`, `model`, `session_title`, `seconds_since_last_response`, `context_tokens`, `prompt_cache_likely_expired` and `estimated_cache_write_usd`. The type extends `BaseHookInput`, the base shared by every hook input.

```typescript
type SessionStartHookInput = BaseHookInput & {
  hook_event_name: "SessionStart";
  source: "startup" | "resume" | "clear" | "compact" | "fork";
  agent_type?: string;
  model?: string;
  session_title?: string;
  seconds_since_last_response?: number;
  context_tokens?: number;
  prompt_cache_likely_expired?: boolean;
  estimated_cache_write_usd?: number;
};
```